**Reporting a problem from hours earlier in a session**

A QA engineer named Inés spent a full day in one Claude Code session migrating tests. Something odd happened in the morning, but she only had time to report it in the afternoon, after the context had been compacted. She began retyping the morning's exchange from memory so the report would make sense.

The `/feedback` command can carry that history. Claude Code 2.1.149 (May 22, 2026) improved `/feedback` reports to include the conversation that happened before context compaction, making issues from earlier in long sessions easier to triage. Inés can run the command in the same session and describe what went wrong:

```
/feedback
```

With that change, the report included the pre-compaction conversation, where her morning issue occurred.